**Where should I stop a latency timer for a previewed reply in Claude Managed Agents: at the final message or at the end of the model request?**

They are adjacent events, and on a normal turn the message comes first. With live previews (incremental text, enabled through `event_deltas[]`), a turn that completes normally follows a fixed order:

```
session.status_running
span.model_request_start
event_start
event_delta   (zero or more)
agent.message (buffered)
span.model_request_end
```

To time first visible text, measure from `span.model_request_start` to the first `event_delta`, and allow for turns where no delta arrives. To time the complete text, stop at the buffered `agent.message`. This order holds only for normal turns. After an error or interrupt the buffered message may never arrive, while `span.model_request_end` still does, so make that event stop the timer too.